**The settings actions on `claude_project_tag_key_updated`**

Four `action` values of the Compliance API activity `claude_project_tag_key_updated` (returned by `GET /v1/compliance/activities`) describe changes to how a tag key for Claude projects is configured. `prompt_on_new_projects_updated` means the setting for asking for a value on new projects was changed. `allow_on_chats_and_sessions_updated` means the setting for allowing the key on chats and sessions was changed, and `require_on_chats_and_sessions_updated` means the same for requiring it there. `allowed_values_changed` means the key was switched between accepting any value and accepting only values from its list.